`client.join(payload)` is the `@zoom/rtms` SDK call that joins the session described by a webhook payload. The SDK Quickstart in the partner-built Zoom plugin's RTMS skill states that it transparently accepts two kinds of identifier: `meeting_uuid`, used by meetings and webinars, and `session_id`, used by Video SDK. Between these products only the webhook event names differ, and the rest of the RTMS protocol is identical.

```javascript
const client = new rtms.Client();
// Accepts both meeting_uuid and session_id transparently
client.join(payload);
```